A Claude Code `/goal`, the completion condition that keeps Claude working turn after turn, clears automatically in three cases. The condition may be met, the evaluating model may judge it impossible to satisfy, or a turn may fail on an error that you have to fix. You can also end the goal yourself before it resolves:

```text
/goal clear
```